**Q: My run of the research demo gave an odd result and I want to see what happened. Are there logs?**

The Multi-Agent Research System, the `research-agent` demo in `anthropics/claude-agent-sdk-demos`, writes its logs to a session folder under `logs/`, named with a date and time:

```
logs/
└── session_YYYYMMDD_HHMMSS/
    ├── transcript.txt
    └── tool_calls.jsonl
```

`transcript.txt` is the human-readable conversation, so open it when you want to follow the run by eye. `tool_calls.jsonl` is a structured log of tool usage written as JSON. The `logs/` folder is separate from `files/`, which holds the research notes, data summaries, charts and final PDF reports that the subagents produce.